Ben coaches a youth swim team and has an AI agent draft his messages to parents. He feels it stops for permission too often, and once it flagged a harmless note. He doesn't know who to tell.

He can tell the agent itself. With Claude Duet, Anthropic's agent, a user says in plain words what they'd like to see or what went wrong, and Claude Duet files a report for Anthropic's team.

Both of Ben's complaints fall in areas that Anthropic, as of its December 10, 2026 update, says are still changing. It names three: how often Claude Duet asks for approval, how users sign in, and how well the sensitive-information checks tell what's private from what's harmless. Those checks are automated and look for sensitive information in messages Claude Duet drafts before they go out.